**Q: New to Managed Agents here. My cleanup script deletes finished sessions and archives old agents from a `limited` sandbox, using our own organization's key. Do I have to move it?**

The `limited` cloud sandbox restrictions in Claude Managed Agents (beta) don't affect those two calls when the key belongs to the session's organization. Unaffected requests with that key include ones that:

- Read or archive agents, sessions, environments or deployments.
- Delete sessions or environments.
- Read or delete session resources.
- Read, archive or delete vaults or vault credentials.

Be careful with the last item. Don't archive or delete a vault or credential from the sandbox in order to replace it, since it can't be used afterward and creating the replacement can fail with any key. Keys from another organization are treated differently and face 403 errors, including on reads.